The supported models for refusals and fallback pricing on Claude Platform number twelve. This pricing says which refusals (declined requests) are billed and what a retry on another model adds. It applies to:

- `claude-fable-5-2`, `claude-fable-5-1`, `claude-fable-5`
- `claude-mythos-5-2`, `claude-mythos-5-1`, `claude-mythos-5`
- `claude-opus-5-6`, `claude-opus-5-5`, `claude-opus-5`
- `claude-sonnet-5-6`, `claude-sonnet-5-5`
- `claude-haiku-5-5`

A billed refusal from any of them costs what any other request costs at that model's prices.